Kwame administers GitHub for a logistics company. A colleague switched on Claude Approvals for every repository in their GitHub organization, yet it still stays off for one repository.

The Compliance API activity feed (`GET /v1/compliance/activities`) shows what the colleague saved. In a `claude_code_review_repository_updated` activity, `approvals_enabled` tells whether Claude Approvals is turned on after the change. It normally concerns the named repository. When `repo_name` is "*", it concerns all repositories of the GitHub organization, as in this excerpt:

```json
{
  "type": "claude_code_review_repository_updated",
  "repo_name": "*",
  "approvals_enabled": true
}
```

A value of true doesn't override an off saved at another level. There are three levels: the repository, its GitHub organization and the whole Claude organization. An off saved on that one repository still holds, so Kwame should check whether the repository itself, or the whole Claude organization, has Claude Approvals turned off.